# Enforcing "only our suppliers' sites" in code

The prompt of a bakery's ingredient-ordering agent says to visit supplier sites only. The developer wants a check that actually refuses other addresses.

The browser toolset for Claude's browser use tool (beta, Anthropic Python and TypeScript SDKs) accepts a URL policy for `navigate`: a function that receives a `BetaURLContext` and the URL string. Raising or throwing `ToolError` blocks the URL; returning nothing allows it.

```python
def url_policy(context: BetaURLContext, url: str) -> None:
    if not is_allowed(url):
        raise ToolError(f"blocked: {url} is not on an allowed host")
```

`is_allowed` is the developer's own host and scheme test. The function goes to the toolset constructor, as `MyBrowser(backend, url_policy=url_policy)` in Python or `new MyBrowser(backend, { urlPolicy })` in TypeScript, where `MyBrowser` is the driver subclass. Without a policy the SDK checks no URL. Even with one, a clicked link or a redirect can reach loopback, link-local and private addresses.